A moving company's nightly comparison forces every record into "agrees" or "disagrees", including records that have no counterpart. The output is cluttered, and some controls are marked as passing simply because nothing contradicted them.

The Security posture check in the Compliance API sets three kinds of item aside before comparing:

- A stored attestation (sign-off) activity whose `action` is not `attested`, `changed`, `renewed`, `cleared`, or `lapsed` stays out of the whole check. Each new `action` value is flagged for review once.
- A stored activity whose control has no entry in the endpoint's response has nothing to compare. The report lists that control as not in the response, never as Passed (`passed`).
- A response entry whose `status` is `descriptive`, `not_applicable`, or `not_evaluated` is skipped. A run on which it is `not_evaluated` does not count for that control.